**Q: What's the syntax for `/schedule` in Claude Code? Cron expression?**

You describe the job in natural language after the command, covering how often it runs and what it should do. For example:

```
/schedule a daily job that looks at all PRs shipped since yesterday and updates our docs based on the changes. Use the Slack MCP to message #docs-update with the changes
```

That prompt gives a cadence (daily), a task (review shipped PRs and update the docs) and a way to report (the Slack MCP, which connects Claude to Slack). The job runs in the cloud, so it continues when your laptop is closed. Scheduled cloud jobs are off by default and may be disabled by your organization's policy.